**My team reaches Claude through a cloud provider. Does the Anthropic Rust crate handle that, and what does setup look like?**

Yes, the Anthropic Rust SDK (beta) includes a client for each cloud platform that it supports. Setup has two parts: enable the platform's Cargo feature, then import its module from `anthropic::platforms`. For Claude Models on Google Cloud (Google managed), the feature and the module are both called `vertex`.

```bash
cargo add anthropic --features vertex
```

```rust
use anthropic::platforms::vertex;

#[tokio::main]
async fn main() -> anthropic::Result<()> {
    let client = vertex::ClientBuilder::from_env()
        .region("global")
        .project("my-project")
        .build()?;
    Ok(())
}
```

Note that the builder comes from the platform module, as `vertex::ClientBuilder`. The features for other platforms are `bedrock`, `aws`, `google-cloud` and `foundry`.